**I'm comparing plans for my team. Am I right that Claude's regular Max plan is $100 a month and gives five times what Pro does?**

Yes. As described in Anthropic's Claude changelog on October 30, 2026, the Max plan costs $100 a month and includes five times the Pro plan's usage. That multiple applies over two windows: every five hours and every week. This distinguishes it from Ultra, the plan formerly called Max 20x, which costs $200 a month on the web, includes 10 times Pro's usage every week, and has no five-hour limit for verified accounts.